**`BetaManagedAgentsTextBlock.builder()` in Java SDK v3**

`BetaManagedAgentsTextBlock.builder()` creates a beta Managed Agents text block. In Claude Java SDK v3 (API version `2026-10-21`), the builder fills in the required one-value `type` as a `JsonValue`, so the old `.type(BetaManagedAgentsTextBlock.Type.TEXT)` call has to be deleted:

```java
BetaManagedAgentsTextBlock block = BetaManagedAgentsTextBlock.builder()
    .text("Hello Claude!")
    .build();
```

With `text` as the sole remaining required field, the class also offers `BetaManagedAgentsTextBlock.of("Hello Claude!")`.